A claim against a supplier in Anthropic's claude-for-manufacturing plugin travels with both sides of the case. Supporting points, each with a cited source, go in `evidence_for`, while contradicting points go in `evidence_against`, a field that has to appear even with nothing in it. Whether nonconforming parts got to a customer is a mandatory boolean, `escape_occurred`. Whether failures grouped by material lot is held in `lot_clustering_observed`, labeled "Degrades". Together these fields belong to the evidence block of the supplier-caused flag contract.